Following a board meeting, chief legal officer Anneke has two instructions: be more cautious about dismissals, and double what departing employees receive. She wants to know how each would show up in her team's drafts.

Her team uses the employment-legal plugin from Anthropic's anthropics/claude-for-legal repository, whose `customize` skill gives an example for each change. Risk posture, the setting for how cautiously issues are flagged, can move from middle to conservative. The example wording for Claude is: "I'll flag more terminations for escalation, recommend more protective release language, and be stricter on restrictive covenants."

For the severance framework, the example goes from 2 weeks/year to 4 weeks/year, after which `/termination-review` uses the new baseline in severance calculations. Anneke makes both edits through `/employment-legal:customize`, one change at a time, confirming each after Claude explains its effect.